Marta, a freelance market researcher, sets up the same instructions and the same link to an outside service three times: in claude.ai, in Cowork, and in Claude Code. She wants to do it once.

A Claude plugin fits. A plugin packages skills, MCP connectors, and commands and agents so they can be added to Claude as one unit. Skills and commands are instructions Claude follows, and connectors reach outside services.

Marta adds the plugin from the plugins page (claude.ai/customize/plugins) in claude.ai or the Claude desktop app. It is saved to her account, so it is also available in Cowork and Claude Code without a second install. Claude Code downloads it at her next session signed in to the same account, and `/reload-plugins` or a restart loads it. The reverse doesn't hold: plugins installed from the Claude Code command line aren't added to her claude.ai account.